`availableModels` is the model allowlist in Claude Code managed settings, the settings an organization deploys to developer machines. When it is present but invalid, Claude Code enforces it as an empty allowlist until it is fixed, which leaves only the Default model available. A non-string entry in the list is stripped, and the valid subset is enforced. The key `availableModelsMatch` has a fallback of its own: an invalid value is treated as `exact` until it is fixed.